A freelancer building a meeting recorder for a small studio has written the class that implements rendering callbacks for the Zoom Windows SDK. The compiler says "incomplete type is not allowed", and he wants to know which lines belong at the top of that class's header file.

That file is what the Windows build-errors guide in the partner-built Zoom plugin for Claude (anthropics/knowledge-work-plugins) calls the renderer delegate header. The guide's fix is to add `#include <zoom_sdk_raw_data_def.h>` there. The reason is that `rawdata/rawdata_renderer_interface.h` only forward-declares `YUVRawDataI420`, while `zoom_sdk_raw_data_def.h` holds the full definition. Its example includes four headers in this order:

```cpp
// YourRendererDelegate.h
#pragma once
#include <windows.h>
#include <cstdint>
#include <rawdata/rawdata_renderer_interface.h>
#include <zoom_sdk_raw_data_def.h>  // Full YUVRawDataI420 definition
```

The first two lines follow the guide's mandatory include order, in which `<windows.h>` and then `<cstdint>` precede every Zoom SDK header.